**Q: I run `claude ultrareview 1234 --post` in a script. Where does the comment link go, and do I lose the findings if posting breaks?**

With `--post` (Claude Code v2.1.227 or later, `github.com` pull requests), the `claude ultrareview` subcommand prints the findings of its research-preview cloud review first, starts the post right afterward, and writes the comment's link to stderr. If the run fails, is stopped, or times out, it posts nothing. If the review completes but the comment doesn't get posted, you keep the results: Claude Code prints the reason to stderr, and the findings remain on stdout so you can post them by hand.